**Slack confirmation in Set Up Slack Channel**

Set Up Slack Channel, the beta Claude API endpoint at `POST /v1/organizations/claude_tag/slack_channels`, checks a channel before setting it up for Claude Tag. Claude's Slack app asks Slack to confirm three things: that the channel is in the workspace named in the request, that it is not archived, and that the app can see it. If the channel fails this confirmation, the request returns 404.